# Code review: production command for a Claude Code self-hosted orchestrator

The change under review starts the orchestrator, the process that spawns runners on demand in a Claude Code self-hosted environment (public beta, Team and Enterprise plans).

```bash
claude self-hosted-runner orchestrator \
  --environment-secret-file /etc/runner/secret \
  --hooks-dir /etc/runner/hooks \
  --hook-label size=small,large \
  --min-idle 2 \
  --health-host 0.0.0.0 \
  --shutdown-drain-sec 7200 \
  --debug-dir /var/tmp/orchestrator
```

**`--hook-label` with `--min-idle 2`.** These two conflict. The label flag hands a session's `--metadata` label to the `spawn-runner` hook, and it requires `--min-idle 0` along with Claude Code v2.1.328 or later. Choose one feature. If you keep the two standby slots and drop the label, add `--exit-if-unused-min` to the runners so extra standby runners reclaim themselves. If you keep the label, set it identically on each replica.

**`--health-host 0.0.0.0`.** The only accepted value is `127.0.0.1`, and anything else makes the orchestrator exit at startup. `/healthz` and `/metrics` are already served on every network interface when the flag is absent, so delete the line if clients connect over the network. The loopback setting makes those clients fail and needs v2.1.334 or later.

**`--shutdown-drain-sec 7200`.** The ceiling is `3600`, enforced at startup. The flag (v2.1.299 or later) is worth keeping at a legal value: on `SIGTERM` the orchestrator stops polling for spawn requests and lets running hooks and any unanswered poll finish within that time. The default `0` stops running hooks at once.

**`--debug-dir`.** Remove it. It writes debug files to disk for each spawn request and shouldn't be set in production.

Revised, keeping labels:

```bash
claude self-hosted-runner orchestrator \
  --environment-secret-file /etc/runner/secret \
  --hooks-dir /etc/runner/hooks \
  --hook-label size=small,large \
  --min-idle 0 \
  --shutdown-drain-sec 90
```